**Feedback requests versus how-to questions in the TRES plugin**

A general question about how a TRES skill works is not meant to start a feedback session. Complaints, requests and praise are: saying "something is broken", "the MCP is returning wrong data", "report a bug", "request a feature", "submit feedback" or "I love this skill" matches the listed triggers. This boundary is written into the description of `tres-request-skill-update`, part of the TRES Finance plugin for Claude Code.